A café owner wants a clip of a barista talking at the counter, with no background tune and no words stamped across the picture. She does like natural room sound and asks whether she should list chatter and the espresso machine in the prompt.

The `quickdesign` skill, written for Claude's use of the `quickdesign` media CLI, keeps the directive minimal. To suppress the layered music bed and burned subtitles, Claude adds two short lines to the video prompt:

```
No music score.
No subtitles or on-screen text.
```

Nothing more is added. The skill says not to enumerate ambient sounds to keep, such as "street noise, café chatter, espresso machine". Its reasoning is that Seedance, whose `seedance-2.0-r2v` model is the skill's default, produces natural ambient audio on its own, and over-prescribing makes the audio feel scripted.